# SuperLawyer in the Claude Marketplace: Questions and Answers

**Is there anything for Claude that handles Korean law, and who makes it?**

Yes. SuperLawyer is a plugin listed in the Claude marketplace, and it was built by Law&Company (로앤컴퍼니 in Korean). The plugin brings SuperLawyer's expertise in Korean law into conversations with Claude. Its listing sums up three uses: "Answer Korean law questions, analyze case documents, and browse your cases". One condition applies before any of that works: you need a SuperLawyer account. The listing describes the plugin in both English and Korean, and the Korean text, which writes the product's name as 슈퍼로이어, repeats both the builder's name and the account requirement.

**I've been assuming the SuperLawyer MCP server only looks up statute text and leaves court decisions out. Is that how it works?**

No, it covers more than that. According to the Claude marketplace listing, the SuperLawyer MCP server answers questions about both Korean statutes and Korean case law, and it cites its sources in those answers. The range the listing describes begins with the provisions that apply to an issue and how they are interpreted. It extends to similar precedents from the Supreme Court and from lower courts, and also to counterarguments against the claims an opposing party makes. Statutes are therefore one part of the coverage, alongside precedents and rebuttal arguments.

**We keep briefs and evidence for each of our cases in SuperLawyer. Am I right that the Claude plugin can work with those files too, and not just general legal questions?**

That's right. Besides answering questions on Korean statutes and case law, the SuperLawyer MCP server supports analysis over the documents held in your case knowledge bases. The Korean description on the Claude marketplace listing calls these 사건별 지식베이스, meaning knowledge bases kept case by case. Three kinds of document are given as examples: case records, documentary evidence and briefs (기록·서증·준비서면 in the Korean text). The listing offers these as examples of what can be analyzed, introduced with "such as". Using the plugin, including this document analysis, requires a SuperLawyer account.

**I'm new to this and have a lot of cases going. How do I tell Claude which one I mean when using SuperLawyer?**

You can list them and choose. The SuperLawyer MCP server, which Law&Company built, lets you bring up the cases in your workspace from within a Claude conversation, so that you can pick the one you want to ask about. This is the capability that the Claude marketplace listing summarizes as "browse your cases". It sits alongside the server's support for analyzing documents in case knowledge bases, such as case records, documentary evidence and briefs. The plugin requires a SuperLawyer account.

**SuperLawyer plugin for Claude: which tools?**

The SuperLawyer listing in the Claude marketplace names three tools:

- `ask_superlawyer`
- `ask_with_matter`
- `list_matters`

They appear under a "Tools" heading as names only, without parameters or individual descriptions. The listing describes the SuperLawyer MCP server's abilities separately, and there are also three of those: answering questions on Korean statutes and case law with cited sources, analyzing documents in a user's case knowledge bases, and listing the cases in the user's workspace so that one can be chosen. Law&Company built the server, and a SuperLawyer account is needed to use it.